Priya keeps one messy document where her to-do list and her past accomplishments run together. When an application is due, she can't find the results she wants to cite, and on Sunday nights she can't tell what to work on next.

Claude can split that into two planning documents from a single prompt, as in Claude Academy's career planning use case. The first is a Career Action Tracker, a DOCX file that looks forward and says what to build next. The second is a Skills Portfolio Log, an XLSX workbook that looks backward and records what is already done, ready to be mined for resume bullets and cover letters.

Priya shares her resume and links to her target roles, then asks Claude to analyze the resume against them and build both files. The two are interconnected and formatted for ongoing use.